# Glossary: schema compilation terms for Claude structured outputs

The entries below cover structured outputs, a stable Claude API feature that makes JSON follow a schema. Some rules and limits differ on Claude 5.5 and earlier models.

**Compilation.** The processing that the API applies to your JSON schemas. For a JSON output schema it takes place before Claude runs, so a large schema can slow the request. Any edit triggers it, down to one changed `description`, and an untouched schema can still be compiled again.

**Strict tool.** A tool defined with `strict: true`. It shares the schema limitations of JSON outputs.

**Complexity limits.** Caps that guard against excessive compilation times. They exist because compile time grows with schema complexity.

**Explicit limit.** There is only one: 256 strict tools per request.

**Internal limits.** Further caps on the size of the compiled schemas. A request under 256 strict tools can still exceed them and receive a 400 error reading `Schema is too complex for compilation.` What counts is the combined complexity of the schemas in the request.

**Feature interaction.** The reason compiled size can be out of proportion. Optional parameters, union types, nested objects, and the tool count affect one another and can make the result disproportionately large.

**Compilation timeout.** The final limit, set at 180 seconds. Schemas that clear the explicit check but compile to very large results might reach it.

**Error-prone requests.** Requests that are more likely to get the 429 `rate_limit_error` or 529 `overloaded_error` compilation errors even with a single JSON output schema. They are requests on Amazon Bedrock or Claude Models on Google Cloud (Google managed), from an organization with HIPAA readiness enabled, or in a workspace with a customer-managed encryption key. Send them at a slower rate.